**Q: I'm new to this. I'd like an assistant to look at how our tests have been running in Cucumber Studio, including builds and environments. What does the Cucumber Studio MCP server give it for that?**

Six tools in the Cucumber Studio MCP server cover test execution data. The server uses the Model Context Protocol (MCP) to give AI assistants access to Cucumber Studio. For test runs it offers `cucumberstudio_list_test_runs` and `cucumberstudio_get_test_run`, and for executions it offers `cucumberstudio_get_test_executions`. Builds have a pair of tools, `cucumberstudio_list_builds` and `cucumberstudio_get_build`. Execution environments have a single tool, `cucumberstudio_list_execution_environments`.